**Decision guide: which instruction to send Claude with a document image**

When you send Claude an image of a document, the accompanying text decides what you get back. The prompts and results below come from the Claude Cookbook transcription recipe (published March 3, 2024), which calls `claude-opus-5-5` through the Anthropic Python SDK.

**You want one part of a busy page.** Describe that part. Being able to specify the target is Claude's advantage over traditional OCR (optical character recognition), and it rests on Claude's reasoning. For a Stack Overflow screenshot, "Transcribe the code in the answer. Only output the code." returned just the answer's code.

**You have handwriting to digitize.** Use "Transcribe this text. Only output the text and nothing else." On handwritten school notes, this gave plain text with the numbering and line breaks intact.

**You have a filled-in form.** Insurance and report forms commonly mix typed and handwritten text. "Transcribe this form exactly." on a vehicle incident report reproduced the headings, the entered values, the blank lines, and the checkboxes, with ■ for checked and □ for unchecked.

**You need an answer more than a copy.** Ask the question directly, which is called document QA. Given a page image and "Which is the most critical issue for live rep support?", the model answered from the hierarchy-of-importance pyramid it found in the image.

**You want no commentary around the result.** End the prompt with an output restriction: "Only output the code.", "Only output the text and nothing else." or "Only output the JSON and nothing else." In the examples that did so, the reply held only what was requested.